The thinking setting in a Claude Sonnet 5 request can be omitted, but omitting it does not switch thinking off. The model's default applies instead. Anthropic's answer-format test on August 18 and 19, 2026 sent no thinking setting for a 20-issue triage job, and about half of the responses included thinking. Those thinking tokens were counted within the output tokens, so the reported output totals for each answer format cover both the thinking and the final answer.